Enterprise Frontier Safeguards (EFS) on Claude Platform lets one user profile stand for an entire application when two conditions are both met. The first is that you answer No to the question about your end users. The second is that you hold the key and bucket yourself. The user profile is then tied to that pairing: use it only with that key and bucket, and with no other. On a cloud platform, including Claude Platform on AWS, ask your account team before you create any user profiles.